Two-step verification by text message is a sign-in safeguard for Claude accounts. It helps protect an account if someone else gains access to the email tied to it. Once it is on, the user signs in with email, Google, or Apple, Claude texts a six-digit code to their phone, and they enter that code to confirm it's them. The feature is offered on Free, Pro, Max, Ultra, and Team plans. Users in an organization on the Enterprise plan, or in one that requires single sign-on (SSO), can't use it.